A night-shift technician is standing beside a press that has just stopped. The old work orders are in one system, the sensor readings in another, the photos on a phone and the manufacturer's PDF in a document library. She could use any of them, but she cannot gather them while the line waits.

The breakdown-diagnosis skill in Anthropic's Claude for Manufacturing plugin, published in the GitHub repository anthropics/claude-plugins-official, is built for that moment. Its `evidence-sources.md` reference says a technician at a stopped machine has five evidence sources available and time to assemble none of them, and adds: "That gap is the skill." The five are listed in order of value:

1. Free-text close-out notes
2. The sensor window
3. Maintenance history
4. Photos
5. The manufacturer's manual

The reference remarks that this order of value is not the one anyone expects.